**Q: My terminal has the LLM gateway URL and key set for Claude Code. How do I tell it's really going through the gateway? I searched our logs for the exact URL and found nothing.**

Run a one-shot prompt from that terminal:

```bash
claude -p "Reply with one word: connected"
```

The test passes when two things are true: the prompt returns a response, and the gateway's log records a `POST` to the `/v1/messages` path with status `200`.

Your search may have missed the entry because of how you matched it. Claude Code adds a query string such as `?beta=true` to the request, so an exact match on the full URL can fail. Search on the path `/v1/messages` instead.